**Will the missed writes replay automatically once permissions are back?**

*Our customer-owned Amazon S3 bucket for Enterprise Frontier Safeguards (EFS) is rejecting writes. I expected the backlog to flush as soon as we fix it.*

Don't count on that. In EFS (beta), repairing the bucket is your part, and afterward Anthropic has to run a recovery. That recovery isn't guaranteed to succeed, so some Sealed Safety Data can be lost even though the bucket is working again.

Two actions help you avoid losing data. Restore the bucket as soon as you can. And if Anthropic has been unable to write for more than about an hour, tell your Anthropic account team at once, then tell them a second time when the bucket works.